**Q: Which model IDs work with multiagent orchestration in Claude Managed Agents? Just the newest Opus?**

Far more than that. Multiagent orchestration in Claude Managed Agents (beta), in which one agent coordinates others within a session, supports 20 models across five families:

- **Fable:** `claude-fable-5-2`, `claude-fable-5-1`, `claude-fable-5`
- **Mythos:** `claude-mythos-5-2`, `claude-mythos-5-1`, `claude-mythos-5`, `claude-mythos-preview`
- **Opus:** `claude-opus-5-6`, `claude-opus-5-5`, `claude-opus-5`, `claude-opus-4-8`, `claude-opus-4-7`, `claude-opus-4-6`, `claude-opus-4-5-20251101`
- **Sonnet:** `claude-sonnet-5-6`, `claude-sonnet-5-5`, `claude-sonnet-5`, `claude-sonnet-4-6`
- **Haiku:** `claude-haiku-5-5`, `claude-haiku-4-5-20251001`

Two of the IDs carry a date suffix, `claude-opus-4-5-20251101` and `claude-haiku-4-5-20251001`, so copy those in full.